There is no separate event type for a canceled download in the Claude API's browser use tool (`browser_toolset_20260801`). Cancellation and failure share one entry in the `state_changes` array of the `browser_state` block your application returns with a tool result. That entry names the download by its `download_id` and `url`. When the browser gives an explanation, pass it along in `error`; when it gives none, send the entry without that field. The shared type is `download_failed`.